**Q: Doesn't the Harvest plugin for Claude stop at time and invoices? I didn't think it had anything for clients or users.**

It does include tools for those. The Harvest plugin for Claude lists two client tools, `create_client` and `list_clients`, along with `list_users` for users and `get_account_settings` for the account. Of these four, `create_client` is the only one named as a creation tool; the other three are named as list or get tools. As with everything else in the plugin, they operate as the signed-in person and only see or change what that person's Harvest role and permissions allow.